Mei runs agent sandboxes on EKS and wrote her own NetworkPolicy allowing outbound traffic only to her git server. The sandboxes still reach the rest of the internet.

Her policy cannot work this way. Kubernetes lets traffic through when any policy allows it, and the `cma-sandboxes` Helm chart, which installs self-hosted Claude Managed Agents sandboxes, already applies `cma-sandbox-internet`. That policy allows everything outbound over IPv4 except the private ranges and the entries in `egress.clusterCIDRs`, so a NetworkPolicy of her own cannot narrow it.

Switching modes is not possible on her cluster either. On platforms other than GKE, meaning `platform: eks` or `platform: generic`, `publicInternet` is the only `egress.mode`. The mode that limits sandboxes to named hosts, `fqdnGke`, is GKE-only and needs Dataplane V2, and Helm refuses it on another platform.